Visibility into Messages API requests, tool uses and Managed Agents sessions comes from spans produced in two places. Spans emitted inside your application by the Anthropic SDK, for every request sent and every tool executed by its tool runner, are SDK tracing. Spans delivered by the Claude API to your observability platform, for the model requests and tool uses it runs, are API tracing. Both belong to Claude Platform's OpenTelemetry feature.